**The `web/` directory of the Chat SDK quickstart**

`web/` holds the chat page of the Chat SDK × Claude Managed Agents quickstart, located at `managed-agents/chat-sdk` in anthropics/claude-quickstarts. The page is built with React and `useChat`, includes the sidebar and the activity feed, and is bundled by esbuild. During development, edits to `web/` apply on browser reload when the server is running under this command:

```bash
npm run dev
```